**Worked example: two requests to the Wix plugin for Claude**

A developer is extending a Wix CLI app with the Wix plugin from the Claude marketplace. For developers, that plugin exists to build, manage and deploy Wix sites and apps through AI-assisted development. The developer uses two prompts suggested in the plugin's listing.

The first request is "Create a dashboard modal for editing product details". For admin interfaces, the plugin has knowledge of the Wix Design System (WDS), a component library. It also includes reference-driven API discovery for Wix SDKs.

The second request is "Set up a data collection for storing user reviews". Apart from its development skills, the plugin has a built-in MCP server, a component that connects to Wix's platform for CMS operations, eCommerce and direct site management.

Both tasks close the same way. The plugin takes care of extension registration, TypeScript validation and build checks automatically. If a manual step remains, for instance enabling a capability in the Wix dashboard, the plugin surfaces it at the end of that task, and the developer completes it.

The listing offers four more prompts that the developer could try next. They ask for a dashboard page for managing customer orders, a backend API endpoint for handling form submissions, a site widget that displays a product carousel, and a service plugin for custom shipping rate calculations.